**I'm new to this and inherited a setup from a teammate. When I tried to register our bucket as External Storage with the Claude API, I got a 409. My guess is that they registered the same bucket earlier and never deleted it. Does that fit?**

Yes, if the error code is `storage_already_registered`. The Claude API's beta External Storage endpoints return that code with HTTP status 409 when the organization already has External Storage for this bucket that it has not deleted. The details type is `BetaStorageAlreadyRegisteredErrorDetails`.

You can find the existing entry by listing the organization's External Storage, which returns the newest first:

```
GET /v1/organizations/external_storage
```

Check the code before acting, because `storage_changed_concurrently` is also a 409.